**We run one codebase against several Claude models. Can a single "no thinking" config cover all of them on the Claude API?**

Probably not without per-model handling, because support differs by model. Thinking is the reasoning a model generates apart from its visible reply. Some Claude models accept a setting that turns it off entirely, or one that turns off only up-front thinking, and they accept it at some effort levels (effort sets how many tokens the model spends on thinking, text and tool calls). Other models reject the setting. For each model in your lineup, confirm whether it accepts the setting and at which effort levels, then send only the combinations of `thinking` setting and effort that the model allows.